A request such as "Design a settings panel with dark mode support" is an example of asking Claude to build a frontend interface. So are "Build a landing page for an AI security startup" and "Create a dashboard for a music streaming app". All three are sample prompts from a Claude marketplace listing, which states that requests for frontend interfaces cause its skill to activate automatically. The listing belongs to the Frontend Design plugin.